Which switches make a Claude Enterprise organization's AI security server start receiving each kind of check? Prompts come through with the default configuration, since **Check prompts and tool calls** starts out on. Tool calls need **Validate tool calls** in addition to that setting. Uploads covered by the beta file checks need **Check files**. In Inference hooks, these three cases correspond to the `prompt`, `tool_call` and `file` events, in that order.